**Artifacts capability (Claude Enterprise custom roles)**

Artifacts is a capability that a custom role can grant on Claude Enterprise plans, where custom roles define which features members can use. A role with Artifacts turned on lets its members create and publish artifacts from Claude Code and Cowork, and share artifacts within the organization. Members who lack it are not shut out: they can open artifacts shared with them, comment on them, and change their data, up to Contributor access. They cannot create, edit, publish, or share artifacts. The capability matters only for members whose role is set to "Custom."